How many SPIFFE workloads should share a rule's access to the Claude API? That number guides the scope of a Workload Identity Federation rule, which should be no broader than needed. For one workload, write out its whole SPIFFE ID (the `spiffe://<trust-domain>/<path>` URI) and leave off any wildcard. For all workloads in a namespace, stop at the namespace segment and add `*`, as in `spiffe://prod.example.com/ns/inference/*`, but only when all of them should map to the same Anthropic service account. Either value goes in `subject_prefix` inside the rule's `match` block.